**Q: I'm new to this and tend to lose track of what I find. Does the Ex Parte connector for Claude help keep research organized, or let me save things?**

Two features of the Ex Parte connector address that. It provides interactive case cards and firm cards, which keep records and their sources together. For saving, there is a bookmark permission: it is optional, and with it you can save useful items you come across while researching U.S. patent litigation. Both features belong to a connector meant for Ex Parte Enterprise users, whose account needs MCP enabled, and record permissions and document availability apply to what you can see.